A freelancer's reimbursement agent has a long configuration: model, system prompt, a custom tool server and allowed tools. To continue an old conversation, he has been retyping the whole block with one extra line. In the Claude Agent SDK for Python, `dataclasses.replace` copies a `ClaudeAgentOptions` object and changes only the `resume` field.

```python
from dataclasses import replace
from claude_agent_sdk import ClaudeSDKClient

async def resume_chat(expense_options, session_id):
    resume_opts = replace(expense_options, resume=session_id)
    async with ClaudeSDKClient(options=resume_opts) as client:
        await client.query("What about $90?")
        turn2 = [m async for m in client.receive_response()]
    return turn2[-1].result
```

`session_id` is the value saved from the earlier run's `ResultMessage.session_id`. The new client, even in a new process, continues the earlier conversation from disk. The transcript sits on the local filesystem, so the session carries across restarts but not across machines.